**Last items on my checklist for linking a cloud account to Anthropic: who closes it out, and what's the sign it worked?**

Whoever started the link closes it out. Once the IAM instructions have been followed in the AWS account or Google Cloud project, that person returns to Anthropic's Verification Portal to complete the verification.

The portal might ask what the account or project is used for. If it serves end customers, the answer is **Customer use**. Settle that beforehand, because changing the answer later might require Anthropic support.

Tick the final box when the portal shows the account or project as **Linked**. That link is what allows Anthropic to tie user profile IDs, your end customers' identifiers, to your user profiles on Amazon Bedrock or Claude Models on Google Cloud (Google managed).